Seeing the words `at your organization's configured rates` on the `Estimated cost` line in Claude Code means that the `modelPricing` managed setting has loaded and the figure uses the organization's rates rather than list price. That line sits in the Session block of the output from `/usage`. An administrator checking a deployment (Claude Code v2.1.242 or later) should run the command in a session that has already received the managed settings.